**Q: My understanding is that I use Data Agent Kit Starter Pack by just describing what I want in plain language inside my coding agent. Is that right?**

Yes, that matches how the plugin is described. According to its listing in the Claude marketplace, Data Agent Kit Starter Pack "acts as an expert assistant" that you direct with natural language prompts, and you write those prompts in your preferred coding agent.

The plugin is a suite of skills for data engineers and database practitioners on Google Cloud, so the prompts concern that kind of work. You might ask your coding agent in ordinary sentences to architect a data pipeline, to transform data with dbt, or to write a BigQuery SQL notebook, all of which the listing names as tasks it supports.